Aisha sells bookkeeping services. A prospect's business partner, new to her records, joined yesterday's meeting, and someone mentioned an accountant who wasn't present. Which of these people should be linked to the opportunity in HubSpot?

The association rules of the `crm-autopilot` skill, in Anthropic's Small Business plugin, settle it. The reference file `hubspot-fields.md` requires every activity to be associated with the deal and with at least one contact.

If the skill creates a contact on the fly while logging an activity, it associates that contact with the deal in the same operation, so the activity shows up on both the contact and deal timelines. That covers the business partner. During activity logging, however, a contact is associated with a deal only if that person actually participated in the email thread or meeting. The accountant was only mentioned, so the skill doesn't link him to Aisha's deal.